**No 400 appears, but the batched request still failed**

Error handling that only watches for a 400 will miss this failure. When a Claude Messages API request includes the wait tool, or one of its `tool_result` blocks has a `status` field, and it is submitted as part of a batch, the problem shows up as that request's result, which reads `errored`. Requests of this kind have to be sent outside a batch. The reason is that batch processing doesn't support async tools.